**I give Claude two different stop strings. How can I tell which one ended the output?**

Read the response's `stop_sequence` field. In the Claude Messages API, you pass custom stop strings in the plural request parameter `stop_sequences`. When Claude encounters one of them, the response comes back with `stop_reason` set to `"stop_sequence"`, and the singular `stop_sequence` field holds the string that fired.

This Python SDK example sets two strings and prints the one that matched:

```python
client = anthropic.Anthropic()
response = client.messages.create(
    model="claude-opus-5-6",
    max_tokens=1024,
    stop_sequences=["END", "STOP"],
    messages=[{"role": "user", "content": "Generate text until you say END"}],
)

if response.stop_reason == "stop_sequence":
    print(f"Stopped at sequence: {response.stop_sequence}")
```

Check `stop_reason` first, since `stop_sequence` is null on an ordinary `end_turn` response.